**`IMeetingServiceEvent` and its required methods**

`IMeetingServiceEvent` is the interface that a meeting event listener implements in the Zoom Meeting SDK for Windows. According to the Zoom plugin's zoom-meeting-sdk-windows skill, an implementing class must supply all of its pure virtual methods, 9 in total. The skill's example gives `onMeetingStatusChanged` real logic and leaves the other eight with empty bodies. The last of them, `onAppSignalPanelUpdated`, is guarded by `#if defined(WIN32)`.

```cpp
void onMeetingStatisticsWarningNotification(StatisticsWarningType type) override {}
void onMeetingParameterNotification(const MeetingParameter* param) override {}
void onSuspendParticipantsActivities() override {}
void onAICompanionActiveChangeNotice(bool isActive) override {}
void onMeetingTopicChanged(const zchar_t* sTopic) override {}
void onMeetingFullToWatchLiveStream(const zchar_t* sLiveStreamUrl) override {}
void onUserNetworkStatusChanged(MeetingComponentType type, ConnectionQuality level, unsigned int userId, bool uplink) override {}
#if defined(WIN32)
void onAppSignalPanelUpdated(IMeetingAppSignalHandler* pHandler) override {}
#endif
```